**Cards, spend and people in the Navan plugin's tool list**

The Claude marketplace lists a Navan plugin whose stated purpose is to let users access and analyze their Navan financial and travel data through Claude. Apart from its transaction tools, the plugin's listed tools fall into groups whose names refer to cards, to spend and funding, and to people.

**Cards.** Six card tools appear, all under the `expense___admin_` prefix. They form three pairs, each with one name built on "search" and one built on "read". For cards, the pair is `expense___admin_searchCards` and `expense___admin_readCard`. For purchase cards, it is `expense___admin_searchPurchaseCards` and `expense___admin_readPurchaseCard`. Purchase card requests have `expense___admin_searchPurchaseCardRequests` and `expense___admin_readPurchaseCardRequest`. In each pair, the search name is plural and the read name is singular.

**Spend and funding.** Three further admin tools carry names about money in aggregate or its funding: `expense___admin_summarizeSpend`, `expense___admin_listSpendAnalysisOptions` and `expense___admin_listCreditLineFundInformation`.

**Users and policy.** Another three admin tools begin with "read" and name users: `expense___admin_readUser`, `expense___admin_readUsers` and `expense___admin_readUserPolicy`. The first two differ only in the final letter.

**HR attributes.** Two tools sit outside the expense prefixes. `company___user_getHrAttributes` and `company___user_getHrAttributeValues` are the Navan plugin's two company tools, one named for HR attributes and the other for the values of those attributes. A reader looking for people-related names in the Navan listing therefore finds them under two prefixes, `expense___admin_` for users and user policy, and `company___user_` for HR attributes.